"Link a cloud account" is the procedure that ties an AWS account, Google Cloud project, or Azure subscription to your Anthropic organization, so that approved programs can apply where you use Claude. It has three parts. You enter the account's ID in the Verification Portal, where organizations request Anthropic's programs. An admin of the account then runs a short setup in the cloud, and the portal checks the result. Setup opens with a step to check for reasons to wait.